Mei tries many Claude Code plugins on her laptop, and she kept a habit of hunting down leftover unpacked files by hand each time she removed one. The leftovers came from MCP bundles, the `.mcpb` and `.dxt` files that a plugin can carry and whose contents get extracted onto the machine.

Her manual sweep for those files became unnecessary with Claude Code 2.1.326, released November 16, 2026. That version changed plugin uninstall so that it also deleted the files extracted from the plugin's MCP bundles. One exception applied: if another plugin used the same bundle, the extracted files were kept. So when Mei uninstalls a plugin and still sees its bundle's files afterward, she should check whether a second plugin relies on that bundle before deleting anything herself. The command `claude --version` confirms which version she is running.